**Q: Can `/claim-chart` critique someone else's work, or does it only build new charts?**

It can audit existing work. Step 6 of the civil workflow in the `/claim-chart` skill, which ships in Anthropic's claude-for-legal Litigation Counsel plugin, is an audit that runs in the review sub-mode. It is intended for three kinds of document: an opposing party's brief on a motion for summary judgment (MSJ), a motion to dismiss, or a draft from outside counsel. Claude goes element by element and asks whether the evidence that the authors cite actually proves that element. It also asks where their chart is thin and what your strongest counter would be.